**Does Rogo just send every task to whichever model gets the most finance answers correct?**

No, correctness is only part of it. Head of Product Strib Walker described Rogo to Anthropic as "a model-agnostic business." It runs dedicated testing of each model across core financial workflows, then dynamically routes tasks to the systems that perform best for a given job. The evaluation framework goes beyond raw financial intelligence and places strong emphasis on artifact creation, meaning outputs such as decks and models, which Walker called central to how financial work is actually consumed. Rogo's internal testing assesses the structure, clarity, and usability of generated outputs in addition to whether they are correct.